**I'm writing the dispatcher for my Claude agent's tools, one of them risky. What can my first reply to a call look like?**

In an async tools loop on the Claude Messages API, the first `tool_result` for any call other than the `wait` tool has one of three forms:

- `"status": "running"`, once a slow tool's work has started in the background. The final result follows later.
- An ordinary final result, when a quick tool ran inline.
- `"status": "failed"`, for a missing input, an unknown tool name or the tool's own exception.

In Python, the unknown-name case is:

```python
{"type": "tool_result", "tool_use_id": tool_use_id, "content": f"Unknown tool: {name}", "status": "failed"}
```

For the risky tool, check its approval and its values against your own records before you start its work.